**Is it true that Vanta's cloud-specific fix instructions started as one engineer's idea?**

Yes, according to Iccha Sethi, Vanta's VP of Engineering. "An engineer had a breakthrough insight: we already track which cloud provider each customer uses," she said in Vanta's Claude case study. Vanta realized it could use that existing knowledge to automatically generate tailored solution templates or specific AWS CLI commands (commands for the AWS command-line interface), which customers could apply immediately to resolve their compliance violations. The remediation system that Vanta built with Claude works this way: when a compliance test fails, it determines the customer's cloud provider and generates fixes for it.